**`update` on organization resources in the Anthropic Rust SDK**

The `update` method follows one pattern for federation rules, service accounts, organization users, workspaces, workspace rate limits and workspace members. It sends `POST` to the path that ends in the resource's ID, and awaiting it returns the resource's own type. For a workspace, the request is `POST /v1/organizations/workspaces/{workspace_id}` and the result is `Workspace`. For an organization user, it is `POST /v1/organizations/users/{user_id}` and the result is `OrganizationUser`.

```rust
// params: WorkspaceUpdateParams; awaiting returns Workspace
client.organization().workspaces().update(params).await
```